Reloading the page is the remedy when a user, working in their own chat in Claude, selects an animation and gets text where a playable result should be. The fix is specific to Claude Science animations, the results that Claude makes from data that changes over time or from a simulation and that play in an interactive viewer on a computer.